**An upgrade that looks finished but isn't**

One mistake in a Kubernetes upgrade of self-hosted Claude Managed Agents may produce no error from Helm: the command reports success while the cluster goes on running the previous release's images. It happens when a copied values file still names those earlier images. To prevent it, search every copy for `image.tag`, `image.reference` and `image.references`, and update any that are set so they refer to the new images.